**Why an MCP webhook refresh can return `Forbidden`**

A client that refreshes an MCP webhook subscription through `events/subscribe` may get `Forbidden` back when the server has already ended that subscription. Nothing is left to renew at that point, so the server handles the refresh as a brand-new subscribe and rejects it while the reason for ending it, such as revoked access, still holds. In the Events extension (SEP-3415, created 2026-10-05), the earlier notice of this is a signed envelope POSTed to the callback URL:

```json
{"type":"terminated","error":{"code":-32024,"message":"Forbidden","data":{"reason":"Access revoked"}}}
```